**Q: I'm new to administering Claude Enterprise. Which switch in a custom role decides who can make things with Claude Design, and can everyone else still see the results?**

The capability you want is Design, which sits under Artifacts among the role's capabilities. It lets members create designs with Claude Design in conversations and in the Artifacts tab.

Everyone else can still work with the output. A member whose custom roles don't grant Design can open, comment on, and use designs shared with them. You could therefore grant Design in the role for your marketing group and leave it off in the role for the stakeholders who only give feedback. The setting applies to members whose role is "Custom," not to those with the User, Admin, or Owner role.